When every number in a column ends in 0 or 5, the values were possibly estimated instead of measured; this is called round number bias. Four other warning signs point to inaccurate data: impossible values (ages > 150, far-future dates, negative durations), stale data (no recent updated_at changes in an active system), default values (one value appearing suspiciously often), and placeholders such as 0, -1, 999999, "N/A", "TBD", "test" or "xxx". These five red flags form the accuracy indicators in the `/explore-data` skill of the data analyst plugin, published in Anthropic's knowledge-work-plugins GitHub repository.